**Q: We have a few differences that we copy from last month's reconciliation into this month's, and a couple of the same type pop up fresh every period. What does Anthropic's finance plugin recommend?**

Two of the best practices in the reconciliation skill of Anthropic's finance plugin apply. "Follow-through" covers the items you keep copying: track open items to resolution, and do not just carry them forward indefinitely. "Root cause analysis" covers the ones that keep reappearing: for recurring reconciling items, investigate and fix the underlying process issue. Each carried-forward item should therefore be pursued until it is resolved, and for the repeating differences the work is to find and repair the process that produces them.